Workload Identity Federation (WIF) authenticates code to the Claude API when it runs in CI, or on a server or cluster that has an identity provider. An identity provider is a service that hands the workload a signed token saying what it is. Under WIF, the code acts as a service account, meaning a named identity in your Claude Console organization that isn't a person, and its access is scoped to one workspace.